"Enterprise deployment realities" is the last of four learning topics listed for the on-demand webinar "How Anthropic and Asana transform work at scale with AI agents." Three subjects fall under it: infrastructure resilience, compliance pathways, and scaling considerations for global organizations. The webinar, hosted on claude.com, treats them as part of its wider theme of transforming work with Claude-powered AI agents at scale.